**Questions and answers: "Making agentic workflows trustworthy and verifiable with a custom DSL"**

*What kind of talk was this?*

It was a Code with Claude session, listed on claude.com with the London "ldn-ext" sessions. Its topic was system design, and the system in question was an agentic research assistant that the session's description calls unconventionally built.

*What carries out the actual tasks in this research assistant?*

Concrete tasks are executed by what the description calls a "quiver of models," that is, a collection of models rather than a single one.

*Where does the plan come from?*

One component of the assistant produces it. The plan is output in a custom programming language, the DSL of the title. The abbreviation means domain-specific language, a language designed for a particular purpose.

*Does the component that writes the plan also interpret it?*

No. Interpretation belongs to another component. Writing the plan, interpreting the plan and executing the tasks are assigned to different parts of the assistant.

*What is distinctive about the planning language?*

The language is Turing-incomplete. Turing-complete languages can describe any computation a general-purpose computer can perform, and a Turing-incomplete one cannot, so it covers a more limited set of programs.

*How did the session present these design decisions?*

It presented the assistant's architectural choices as "concrete instantiations of company values." On that view, the structure of the research assistant is a specific, built expression of what the company values.